Someone calling the Claude Managed Agents beta directly over HTTP, with no SDK involved, states four things in the request headers. The body is JSON, so `Content-Type: application/json` is sent. The API key goes in `x-api-key`. The API version is declared with `anthropic-version: 2026-10-21`, and the beta is declared with `anthropic-beta: managed-agents-2026-04-01`. These four headers are common to the calls that create environments, agents and sessions.